# Design note: long conversations with async tools

This note covers a Claude Messages API agent whose conversations run long and contain async calls. A running result is a `tool_result` with `status: "running"`, and a late result follows an earlier result of the same call. Both stay in `messages` after the call ends, and they keep constraining later requests.

## Shortening the history

The `compaction` parameter belongs to compaction on demand. It must be left out while `messages` contain a running or late result, and finishing every call doesn't lift the rule. Setting it returns a 400 error with the message `` `compaction` cannot be used with a running or late `tool_result` ``.

The design uses compaction at a token threshold, which is a `context_management` edit and works with async tools. One exception applies: the API rejects threshold compaction when `messages` already include a `compaction` block that compaction on demand returned. Such a conversation can use the `compaction` parameter again after its async calls become ordinary calls with one final result each.

## Keeping tool definitions

The agent doesn't prune a custom tool's definition when the tool's work is over. While a call's running result remains in `messages`, every request has to define that call's tool as a custom tool. Otherwise the API returns the 400 error `only when the call's tool is a custom tool that the request defines`. Restoring the definition fixes the request, whereas removing only a late result leaves the error in place.

## Reading the failure

The path at the start of that error, such as `messages.2.content.0`, identifies the call's running result. It can name an old block in a request that adds no result, so diagnosis begins with the call at that path and its tool.